**Private channel memory in Claude Tag**

A private channel's memory store is where Claude Tag, Claude working in Slack on Team and Enterprise plans, saves what it learns in that private channel. In such a channel Claude Tag can read the shared workspace memory, the pool that public channels add to, but it writes only to the channel's own store. Nothing learned in the private channel leaks into the shared pool. Direct messages and other Slack workspaces stay separate, whether the channel in question is public or private.